**Pausing a sign-in connection has a side effect**

Viktor, an administrator at an engineering firm, wants to switch off one subsidiary's Okta sign-in to Claude for a while without deleting anything. He expects the subsidiary's staff to be shut out in the meantime.

They won't be. When single sign-on (SSO) is turned off for an identity provider (one SSO application) in the setup portal, Require SSO turns off on the domains that route to it and to no other identity provider with SSO set up. Users on those domains can then sign in without SSO.

The subsidiary's domain routes only to Okta, so its Require SSO setting would turn off. A domain that also routes to another identity provider with SSO set up isn't in that group. This behavior applies to multiple identity providers, in beta for parent organizations enrolled in centralized management, on Enterprise plans and Claude Platform.